Serving healthcare professionals better is the stated purpose of Intelligent Medical Insights, which its owner says is powered by Claude. That company also describes Claude as "anchoring the agentic AI ecosystem behind a rapidly growing set of use cases." Company-wide scaling was described as under exploration, using Claude Enterprise, with the aim of delivering innovative medicines to patients around the world faster. These statements, published on Anthropic's life sciences page, come from AbbVie.